A support engineer is about to cover her team's build pipelines for a week and wants to see what an orderly response to a build-failure alert looks like. One worked example is `test-fixtures/corpus/threads/INC-2006.md` in Anthropic's `anthropics/oncall-kit` GitHub repository, a reference implementation that is not maintained. The thread is labeled "FICTIONAL — test fixture", so it is not a record of a real outage.

In the thread, dated 2026-06-02, a `ci-failure-rate` alert fires for CI (continuous integration), and the responder, Mel Ortiz, works in this order:

1. Scope the failure rate by pipeline, six hours against yesterday, with `sum(ci.test.failures) by (pipeline)`.
2. Check the timeline: the releases feed and merges to `ci/` paths in the last two hours.
3. Read one full failure log rather than only the summary.
4. Name the root cause.
5. Route the fix to an owner.
6. Resolve once metrics are back to baseline.